**Carta Healthcare and Lighthouse: the figures**

The numbers below come from Anthropic's April 8, 2026 article about Carta Healthcare, a clinical data management company whose Lighthouse platform performs clinical data abstraction with Claude in Amazon Bedrock. Clinical data abstraction is the work of turning patient records into registry-ready data.

**Company, as of the article**

| Item | Figure |
|---|---|
| Founded | 2017 |
| CEO | Brent Dover |
| Growth | 10x in the previous 3 years |
| Hospitals supported | 125+ |

**Manual abstraction workload**

| Item | Figure |
|---|---|
| Routine case | Can take 60 minutes |
| Complex case | Can take five or six hours |
| One registry program at a large health system | More than 11,000 hours of skilled labor annually |

Those hours are spent by trained abstractors, who read charts, interpret physician notes, reconcile documentation that conflicts and use clinical judgment wherever the record is unclear.

**Lighthouse at one large health system**

| Item | Figure |
|---|---|
| Surgical cases processed | Over 22,000 annually |
| Hospitals | 14 |
| Inter-rater reliability | 98-99% |

Inter-rater reliability is the industry's standard measure of abstraction accuracy. The third table describes a single health system of 14 hospitals, whereas the figure of more than 125 hospitals covers everyone the company supported. The labor figure is also narrowly defined: it applies to one registry program at a large health system over one year.